**Discover (older Claude Desktop versions)**

**Discover** is the option on the Plugins page that shows administrators' plugins to Claude for Government users running Claude Desktop versions earlier than 19.9903.0. Two older ranges differ further. On versions earlier than 18.35363.0, the user must also select the **Organization** tab inside **Discover**. On versions earlier than 2.2553.0, the option has a different name, **Browse**. Plugins are packages that add capabilities such as skills and hooks to Claude.